**Q: I'd like to know who actually sits on the MCP group that works on transports. Is there a public list somewhere?**

Yes. The Model Context Protocol (MCP) Transports Working Group (WG) publishes its current members in a membership roster on GitHub. Open the `modelcontextprotocol/transports-wg` repository and read the Members section of its `GOVERNANCE.md` file, at https://github.com/modelcontextprotocol/transports-wg/blob/main/GOVERNANCE.md#members. The group's charter does not name the members one by one and points to that roster instead, so the roster is the place to check for the current list. The charter does name the two WG Leads, Kurtis Van Gent and Shaun Smith, and it says that approval of a new WG Member rests with WG Member sponsors.